Adaptive thinking, written `thinking: { type: "adaptive" }` in the Anthropic Ruby SDK, is the extended thinking mode to use on Fable / Mythos 5, 5.1 and 5.2, on Opus 4.6 and later, and on Sonnet 4.6 and later. The thinking budget field `budget_tokens` is deprecated on Opus 4.6 and Sonnet 4.6. It is removed on Fable / Mythos 5/5.1/5.2, Opus 4.7+ and Sonnet 5+, where sending it returns a 400.

```ruby
thinking: { type: "adaptive" }
```